How much will token counts shift when your application switches Claude models? Two measurements of one request answer that: the first names your current model and the second names the target. The gap between the returned `input_tokens` numbers is the tokenizer difference for that content.

```python
client = anthropic.Anthropic()
messages = [{"role": "user", "content": "Hello, Claude"}]

current = client.messages.count_tokens(model="claude-sonnet-4-6", messages=messages)
target = client.messages.count_tokens(model="claude-mythos-5-2", messages=messages)
print(current.json(), target.json())
```

The Python comparison above works because the token counting endpoint uses the tokenizer of whichever `model` it receives.